Lena has written a Python dataclass describing the answer she wants from her agent. A colleague's note says "just pass `output_schema`," and she wonders whether that name can be trusted for the SDK version she has installed.

She is setting up structured outputs in the Python Claude Agent SDK, which make the model return JSON validated against her schema. The schema reaches the agent through `ClaudeAgentOptions`. However, the exact parameter name may vary by SDK version. The key `output_schema` appears in Anthropic's agent-sdk-workshop only as a conceptual illustration, with a comment to check current docs for the real name. Lena should open the Python SDK reference for `ClaudeAgentOptions`, search for "structured" or "schema", and use the parameter name she finds there.